**Triage notes: three reports closed as expected behavior**

These tickets came from a team running Claude Managed Agents on a self-hosted environment, where `bash` and file operations execute in the team's container through a Python `EnvironmentWorker`.

**"The firewall blocks all outbound traffic, yet the agent fetched a web page."** The request never passed through the firewall. Anthropic's servers run `web_fetch` and `web_search` in both environment types. To limit them, switch them off with `enabled` or list domains in `allowed_domains` / `blocked_domains` in the agent toolset. The organization's web settings, on the Console's Capabilities page, govern these tools as well.

**"A file in a `read_only` memory store changed mid-session."** What changed was the downloaded copy under `/mnt/memory/`. The setting guards against upload and leaves local files editable by `bash`. Subsequent tool calls in the same session see the altered content until the store next changes that memory. Where the local view must stay fixed, mount the path read-only or remove `bash` from the agent. Memory stores on self-hosted environments require the Python, TypeScript or Go SDK worker, and they are unavailable on Claude Platform on AWS and Claude Models on Google Cloud (Anthropic managed).

**"A script wrote outside its directory and Anthropic did not stop it."** Confinement inside your container is outside Anthropic's reach. It is one of four things Anthropic cannot do for a self-hosted sandbox:

- sandbox tool execution within your container
- verify your image or supply chain
- revoke a leaked environment key at short notice
- enforce retention once tool output has arrived on your infrastructure

The fix for this ticket was a non-root user and a read-only root filesystem.